**BigQuery job types and the `load` job**

`load` is one of four BigQuery job types, and a job sets exactly one of `configuration.query`, `.load`, `.extract` or `.copy`. A `load` job ingests data from GCS into a table. The bigquery-api skill in claude-tag-plugins lists its key fields as `sourceUris`, `destinationTable`, `sourceFormat`, `schema`, `autodetect`, `writeDisposition`, `skipLeadingRows` and `fieldDelimiter`. The `sourceFormat` values are `CSV`, `NEWLINE_DELIMITED_JSON`, `PARQUET`, `AVRO` and `ORC`, and the GCS locations are given as `gs://` URIs:

```
sourceUris:["gs://..."]
```